A reliability engineer wants to pick this month's improvement target. Many stops were logged with no reason, and one press is still stopped as she reads.

The morning-plant-pulse skill in Anthropic's Claude for Manufacturing plugin always shows two downtime rankings from the `downtime` key of `pulse_model.json`: `by_asset` for machines and `by_code` for reason codes. Each is ranked by minutes (`rank_minutes`) and by events (`rank_events`). Ranks run 1, 2, 2, 4, so two tied entries share second place and the next is fourth.

`by_code` never holds `Other` or blank. The stops without a reason appear ahead of it, because the skill states `uncoded_events` out of `events` first, as its own finding. Her stopped press is an ongoing stop, which counts as an event with no minutes.